**Validating results in programmatic tool calling (Claude API)**

Programmatic tool calling passes the output of user-defined tools to code that Claude runs in a code execution container (tool version `code_execution_20260120` or later). Those results come back as strings, and a string can hold any content, including code snippets or executable commands that the execution environment might process. If a tool returns data from external sources or accepts user input, its output carries a code injection risk whenever it is interpreted or run as code. Developers should validate such results before use.